`"amount": "2500"` sets a hard spend cap of $25.00 on a session in Claude Managed Agents (beta `managed-agents-2026-04-01`). The field sits inside `max_list_cost`, which in turn sits inside the session's `budget`. Two rules explain the value. The unit is the minor unit of the currency, meaning cents, so 2500 equals twenty-five dollars. The format is an integer string, so the digits are quoted and carry no decimal point.

```json
"max_list_cost": { "amount": "2500", "currency": "USD" }
```

USD is the only currency accepted, and the cap is list-priced.